Workato is a plugin listed in the plugins section of the Claude marketplace, at claude.com/marketplace/plugins/workato. The listing carries the tagline "Automate workflows and connect your business apps" and includes an "Add to Claude" link, through which the plugin can be added to Claude. It works through Workato's enterprise automation platform.